Getting Claude to describe a file on disk takes three steps: a tool use request, a tool result and a text answer. Asked to summarize `./main.py`, a Claude 4 or later model requests `{"command": "view", "path": "./main.py"}`. The developer's server, not Claude, opens the file and returns what it contains, for instance a hello function that prints "hi there". Claude responds that the code prints a greeting. The built-in feature behind this exchange is the Text Editor Tool, version `text_editor_20250728` for those models.